Six months of log lines sit on the server of a homework-grading tool, one line for every Claude API call. The teacher-turned-developer who runs it has been sorting those lines by duration, yet grading one essay takes several calls, so the sorted list says little about how long an essay takes.

The logs become a latency profile once they are regrouped. For each call, take its timestamp and its `usage` object, the record of token counts that the application logged with the call. Then roll those records up per task, which here means per graded essay. The result describes the wait for a finished essay rather than for a single request. This is the cheapest evidence available, and it is unbilled because no new request is sent. Structural questions, such as what happens between calls, still require reading the code.